**A friend landed on platform.claude.com hoping to ask Claude for recipe ideas. Wrong place?**

*He saw talk of SDKs and API calls and got nervous. I build with the API myself, but I'm not sure what to tell him.*

Send him to claude.ai, which is the site for people who want to chat with Claude. The address he found, platform.claude.com, is the Claude Console, a place to craft and test prompts directly in the browser. The nearby Claude Platform resources about installing an SDK or making a first API call serve developers integrating Claude into their own applications, as you do. For a conversation about tonight's dinner, https://claude.ai is the link to give him.